**Moving Claude for M365 to the Enterprise Admin Console**

A move from a third-party platform deployment of Claude for M365 to the Enterprise Admin Console carries some history over. After a member connects, conversations made through that same connection move to the member's Claude account the next time the add-in loads. Those tied to a Microsoft account wait until Office confirms that account. Conversations made through any other connection stop appearing and remain on disk. The member steps ask the user to sign out first, and that sign-out deletes all Outlook conversations in the same storage.